**Partway through a game session, my server decides the narrator must switch to Spanish. My two ideas are editing `system` or tacking a note onto the player's message. Is either good?**

Each costs you something in the Claude Messages API. Editing the top-level `system` field changes the very beginning of the prompt, which invalidates the prompt cache for everything after it. A note in the player's message is ordinary user text, not a system instruction.

A mid-conversation system message avoids both problems. Append a message with `"role": "system"` to `messages` where the language switch begins. The cached prefix is unchanged, so the next request still reads it from cache, and the instruction is applied as a system instruction. The feature is stable on supported models such as `claude-sonnet-5-5`. On an unsupported model, migrate or use the top-level `system` field.